Before the summer season, a campsite wants packing checklists for its guests, and the developer behind its PHP reservation site plans a small trial with Claude first. He assumes a single dependency will do. The PHP quickstart for the Claude API installs two Composer packages, both named in one command: `anthropic-ai/sdk`, which is the Anthropic PHP SDK, and `guzzlehttp/guzzle` with the version constraint `^7`.

```bash
mkdir claude-quickstart && cd claude-quickstart
composer require "anthropic-ai/sdk" "guzzlehttp/guzzle:^7"
```

The constraint is attached to the Guzzle name after a colon, and the SDK is listed without one. He then writes his request in a file called `quickstart.php`, which loads both packages with `require 'vendor/autoload.php';`, and runs it from the project directory:

```bash
php quickstart.php
```

The SDK picks up `ANTHROPIC_API_KEY` from the environment automatically when it is set.